`credentials`, an argument of `anthropic.Anthropic` in the Python SDK, accepts an Idira Secure Workload Access (SWA) token provider wrapped in `WorkloadIdentityCredentials`. The provider here, `fetch_jwt_svid`, is your function that returns the JWT-SVID (identity token) from the SWA Agent as a string.

```python
import os
import anthropic
from anthropic import WorkloadIdentityCredentials

client = anthropic.Anthropic(
    credentials=WorkloadIdentityCredentials(
        identity_token_provider=fetch_jwt_svid,
        federation_rule_id=os.environ["ANTHROPIC_FEDERATION_RULE_ID"],
        organization_id=os.environ["ANTHROPIC_ORGANIZATION_ID"],
        service_account_id=os.environ["ANTHROPIC_SERVICE_ACCOUNT_ID"],
        workspace_id=os.environ.get("ANTHROPIC_WORKSPACE_ID"),
    ),
)
```

The SDK calls the provider each time it needs a new access token.